**Automated grading in an eval set for Claude**

Automated grading over a larger number of test cases is the better choice when building an eval set for Claude, compared with high-quality human grading over fewer test cases. An eval set is the collection of test cases used to measure how well a system performs. This preference was stated in a reference answer in the evaluation set of the Claude Cookbook guide "Retrieval augmented generation", dated July 2, 2024.